**The `mcp-client-*` beta headers for MCP tunnels**

`mcp-client-2026-11-21`, `mcp-client-2026-09-15` and `mcp-client-2025-11-20` are the beta headers that let a Messages API request use MCP tunnels, the research preview feature on Claude Platform for calling private Model Context Protocol (MCP) servers. One of them is required, and any one of the three satisfies the requirement. In the Python SDK, the value goes in `betas`:

```python
client = anthropic.Anthropic()

response = client.beta.messages.create(
    model="claude-opus-5-6",
    max_tokens=1000,
    messages=[{"role": "user", "content": "Use the hello tool to greet tunnel."}],
    mcp_servers=[
        {
            "type": "url",
            "url": "https://echo.YOUR_TUNNEL_DOMAIN_HERE/mcp",
            "name": "echo",
        }
    ],
    tools=[{"type": "mcp_toolset", "mcp_server_name": "echo"}],
    betas=["mcp-client-2025-11-20"],
)
```